The Robin (Workplace) listing in the Claude marketplace describes whose identity Claude uses when it works with the Robin workplace platform. According to the listing, Claude acts as the signed-in user. Two limits apply to what it does in the integration: that user's Robin permissions and the booking policies of the user's organization.